A four-hour contract review finished in forty-five minutes, on a real contract that the watching legal team recognizes, is Anthropic's example of why early adopters should demonstrate Claude Cowork live to their colleagues. Alongside such demos, Anthropic suggests meeting pilot teams every week. The stated purpose is to catch edge cases while they are still fresh and address them ahead of a wider rollout, rather than to micromanage. Both recommendations appear in the guide "Deploying Claude across your organization."